**`ssh -V` for Claude Desktop on Windows**

`ssh -V` shows whether a Windows device has an OpenSSH client that Claude Desktop can use. Run it in a Command Prompt window, signed in as the user:

```
ssh -V
```

The version should start with `OpenSSH_for_Windows_` and be 9.4 or later. For any other output, run `ssh.exe -V` in `%SystemRoot%\System32\OpenSSH`, and then in `%ProgramFiles%\OpenSSH`. Claude Desktop uses the first usable client on the `PATH`, then in those folders in that order. If `sshClientPath` is set, check that program instead.